# Billing accounts in Claude for government

Claude for government pays for usage through a funding pool called a **billing account**. One billing account pays for one or more organizations in a tenant. When people in an organization work on self-managed seat tiers, their usage draws directly from the account's balance, and Anthropic is the party that adds credit to the account.

Because a single account can fund several organizations, its balance is shared by all of them. If one account funds two organizations in the same tenant, both spend from the same pool, and the balance does not say how much either one used. An organization's own usage is shown on the **Analytics** page.

Organization owners see their side of this arrangement on the **Billing** page of the organization admin portal. The page covers three things:

- the balance that the organization spends from,
- any spend caps set on the organization,
- the organization's seat allocation.

The **Billing** tab is not always present in the navigation. Two conditions must both hold for it to appear: the billing account is active, and the owner's own organization is active on that account. An active account does not produce the tab for an organization that is not active on it.

Funding itself is arranged with Anthropic by the tenant administrators. An organization owner who has a question about credits, or who wants a spend cap changed, contacts the tenant administrators.